**Q: I assumed the Task Board in the Claude Agent SDK email agent demo only shows tasks I add by hand. Is that right? And how do I add one anyway?**

Manual creation is only one of two routes. In the email agent demo (anthropics/claude-agent-sdk-demos), you add a task yourself by asking the agent in plain language:

```
Create a task to review the quarterly report, high priority, due next Friday
```

Tasks can also show up automatically, because the system can extract action items from emails. Tasks link back to their source emails, so you can find the message that a task came from. The board arranges tasks Kanban-style in three columns: To Do, In Progress and Done.